**Halt rule: skip the action, keep the result**

The halt rule applies to batch actions, the turns in which the Claude API's browser use tool (`browser_toolset_20260801`) produces several member calls. A supported model such as `claude-opus-5-6` plans those calls assuming that each earlier one succeeds. Once a call fails, that assumption no longer holds, and your executor (the code driving the browser) must not run the remaining calls. Skipping covers execution only: every skipped call still receives its own `tool_result`, marked `is_error: true`.